**Decision guide: which Compliance API endpoint answers a question about remote sessions**

Anthropic's Compliance API has a list endpoint and a messages endpoint for remote sessions, which are Cowork sessions running in Anthropic-managed cloud environments. The right one depends on what is needed.

**To see remote sessions across organizations,** call the list endpoint. It covers the organizations that the calling key may read.

```
GET /v1/compliance/apps/sessions/remote
```

**To read what happened in a single session,** call the messages endpoint with that session's identifier in the path. It returns the transcript, made up of user prompts, assistant responses, and tool calls and results.

```
GET /v1/compliance/apps/sessions/remote/{claude_remote_session_id}/messages
```

**For a session's attributes,** either response will do. The `RemoteListResponse` object, which is the metadata for one remote session, is returned in the list response and again in the `session` field of the messages response. That object carries attributes only, so it cannot stand in for a transcript.

**For thinking blocks or images,** neither endpoint helps. The transcript leaves both out, and the metadata object has no transcript content at all.

**For text that Claude's apps added to a user's message,** use the messages endpoint and expect one gap. The apps add some notes for the assistant without showing them to the user, and some of those notes are withheld. A withheld note comes back as an empty `text` block marked `added_as_context: true`. Added text other than those withheld notes is returned in full.